**Q: Tweaked a prompt in the Long-Horizon Coding Agent Demo and merged to `main`. That's enough for the next run to pick it up, yes?**

No. Just merging to `main` does nothing for a prompt change. In Anthropic's archived riv2025-long-horizon-coding-agent-demo repository, the prompts are baked into the Docker image by this Dockerfile line:

```dockerfile
COPY prompts/ ./prompts/
```

Because the files are copied into the image, any prompt change requires rebuilding the Docker image and pushing it. The repository's onboarding guide points to the Deploying Changes table in `CLAUDE.md` for a breakdown of which changes need a rebuild and which don't. Remember that the rebuilt image must target `linux/arm64`.